**One mix-up, two possible labels**

Two chats that share a storage key, or a store that multiplexes sessions incorrectly, can send one conversation's block into another's Claude API request. How preserved thinking labels the mistake depends on length. In a short conversation it looks routine: kind `multiple`, pattern `system_and_tools_changed`. Comparing request pairs gives no diff, as the block belongs to another conversation, and the repair lies in how sessions are keyed. In a long conversation the diagnosis is explicit: `foreign_prefix`, kind `unrelated`.